**Q: Our Enterprise org wants scheduled tasks in chat and Cowork, but not the preview ones in Claude Code. Can I flip the admin toggle that way?**

That toggle can't make the split. On Team and Enterprise plans, there is one scheduled tasks toggle, at **Organization settings > Capabilities > Remote sessions**, and it must be on for either kind of task.

The two kinds are cloud scheduled tasks in Claude Code, which are in research preview even on Enterprise, and cloud scheduled tasks in claude.ai chat and Claude Cowork, which are generally available on Enterprise plans with Chat and Cowork unified turned on. An Owner can't use the toggle to allow the generally available kind and block the preview kind. Turning it off stops existing scheduled tasks and prevents new ones.